Priya upgraded the C++ library behind her headless meeting bot to version 2.4.12. Her class for receiving video frames implements only two methods, and she wants to know whether something is missing.

The Linux guide in the Zoom plugin's video-sdk skill (partner-built/zoom-plugin in the GitHub repository anthropics/knowledge-work-plugins) lists three methods for a subclass of `IZoomVideoSDKRawDataPipeDelegate`, the Zoom Video SDK interface that receives raw frames. The third, `onShareCursorDataReceived`, is required in SDK 2.4.12, and an empty body is enough.

```cpp
class VideoDelegate : public IZoomVideoSDKRawDataPipeDelegate {
    virtual void onRawDataFrameReceived(YUVRawDataI420* data) override { /* handle */ }
    virtual void onRawDataStatusChanged(RawDataStatus status) override { /* handle */ }
    virtual void onShareCursorDataReceived(ZoomVideoSDKShareCursorData info) override {} // REQUIRED in 2.4.12
};
```

The guide warns that interface methods may be added or removed between SDK versions, so this list of three may differ in another release.